Developers who need to build, extend, or manage ServiceNow applications, workflows, and agents have a Claude plugin described for that job. According to the plugin's own listing in the Claude marketplace, it helps with this work by using the ServiceNow SDK. The plugin carries the same name as that toolkit and is listed as ServiceNow SDK.